**Provider variables that bypass server-managed settings**

The `CLAUDE_CODE_USE_*` provider variables and `ANTHROPIC_BASE_URL` configure Claude Code for a third-party model provider, and doing so bypasses server-managed settings, the central configuration for Claude for Teams and Claude for Enterprise organizations. The bypass includes setting any of these:

```
CLAUDE_CODE_USE_BEDROCK
CLAUDE_CODE_USE_MANTLE
CLAUDE_CODE_USE_VERTEX
CLAUDE_CODE_USE_FOUNDRY
CLAUDE_CODE_USE_ANTHROPIC_AWS
```

It also includes giving `ANTHROPIC_BASE_URL` a non-default value.